**Grant drafts deserve the best pass**

A nonprofit's writing tool polishes grant proposals with reasoning switched off. For final drafts, the developer raises the effort level to `xhigh` and changes nothing else. The Claude API returns a 400 `invalid_request_error`:

```text
output_config.effort 'xhigh' is not supported when thinking is disabled on this model. Use effort 'high' or below, or enable thinking.
```

Some Claude models limit effort while thinking is off, whether it was turned off with `"disabled"` or with `"between_tools"`. On those models, `xhigh` and `max` both trigger a 400. Since he wants the higher effort, thinking has to be on. He can omit the `thinking` field or send the adaptive type:

```json
{
  "thinking": {"type": "adaptive"},
  "output_config": {"effort": "xhigh"}
}
```

The phrase "enable thinking" doesn't mean the `"enabled"` type, which these models reject. Keeping thinking off instead requires one effort level, `high` or below.